**Q: I heard the deal-sourcing skill avoids attachments in the first email and steers clear of "Investment Opportunity" as a subject line. Correct?**

Both points are right. The email draft guidelines in the deal-sourcing skill, from the private-equity plugin of anthropics/financial-services, say no attachments on first touch, meaning the first message to a founder. They ask for a short, specific subject line that references the company or sector rather than "Investment Opportunity". The email should also include a clear but low-pressure call to action (CTA). As for where the draft ends up, Claude is told to draft in Gmail if it is available, and otherwise to output the email as text for the user to copy.